# Worked example: mapping a market and looking for an open position

Suppose a product manager at a project management software company uses the `competitive-brief` skill from Anthropic's product-management plugin (knowledge-work-plugins repository) to study two hypothetical rivals, Competitor A and Competitor B.

She begins with a landscape map, which places competitors along meaningful dimensions. The skill suggests five common axes: breadth vs depth (suite or point solution), SMB vs enterprise (market segment focus), self-serve vs sales-led (go-to-market approach), simple vs powerful (product complexity), and horizontal vs vertical (general purpose or industry-specific). It advises picking axes that reveal strategic positioning differences relevant to the market, because the right ones make competitive dynamics visible. In this example both rivals sell general-purpose tools, so horizontal vs vertical would not separate them. She picks SMB vs enterprise and self-serve vs sales-led.

Next she extracts each rival's positioning with the skill's template: "For [target customer] who [need/problem], [Product] is a [category] that [key benefit]. Unlike [competitor/alternative], [Product] [key differentiator]." Her version for Competitor A reads: "For small teams who miss deadlines, Competitor A is a project management tool that keeps work on schedule. Unlike spreadsheets, Competitor A is all-in-one."

With both statements written, she sorts the claims into the skill's four kinds of positioning gaps and opportunities. If every competitor says "all-in-one" and the phrase has lost meaning, that is a crowded position. A claim that Competitor B makes but cannot fully deliver on is a vulnerable position. A new value proposition driven by a market change, such as AI, remote work or compliance, is an emerging position. A value proposition that matters to buyers and that no competitor owns is an unclaimed position.